**Worked example: a baseline and fix plan for preserved thinking**

A team calls Claude Opus 5.5 through the Claude API from a support chat and a background agent loop, both on one key. It wants to fix prefix breaks, which occur when an edit to earlier request content invalidates the `thinking` blocks that follow. The figures below are illustrative.

Sharing a key does not make the two paths one harness, so the team profiles, fixes and validates each separately. Before changing code, it records two numbers per class on a fixed test slice.

| Class | Conversations with at least one break | First breaking turn |
|---|---|---|
| Chat | 4 of 20 | 9, 11, 12, 14 |
| Agent loop | 3 of 10 | 2, 2, 3 |

Only chat has an eval. The team checks its logs and finds that those runs received no 400s from the preserved-thinking check, which makes the score a clean baseline. Runs that had hit such errors would not qualify.

In the agent loop, a storage round trip alters earlier messages. Removing that edit changes how history is carried while leaving what the model is told untouched. The missing eval is no obstacle: the drop count serves as a measurement, and the safety fix goes ahead.

In chat, the cause is client-side compaction, and the proposed fix replaces the compaction scheme. That is one of three fixes that can change behavior and so need an eval. The other two are deliberately dropping thinking at a boundary and altering what Claude is told or trusts, for instance by sending fewer reminders or moving a file out of `system`.